Two sisters, one living in Lisbon and the other in Edinburgh, each notice personal details in responses from Claude. The older one contacts Anthropic first. The younger one figures she can wait for that answer and assume it applies to her as well.

She should not assume so. When someone contacts Anthropic about personal data included in a Claude response, Anthropic considers the specific circumstances of that request in accordance with local legal requirements. The younger sister's concern involves her own data and her own response, so she should contact Anthropic herself and give relevant detail, such as her name, email address, the prompt used and screenshots of the response. This process is described in Anthropic's guidance for consumer products such as Claude Free, Pro and Max.